Occasionally, in a Claude Messages API request that includes `tools`, the internal step meant to summarize the conversation ends in a tool call, and no summary text gets written. This is a known limitation of threshold compaction (beta). The prevention is a summarization prompt, supplied through `instructions`, that tells the model outright not to call tools; message threads can't take that route, as they don't accept `instructions`. To recognize the failure, inspect the response for a `compaction` block whose value is `content: null`.